**A sample bug for trying the Sentry fix workflow**

Trying an agent that repairs production errors requires an error to repair. Anthropic's Sentry example for Claude Managed Agents supplies one in a small checkout service built on Express, which responds with a 500 whenever a cart has no coupon code. The quickstart's `CLAUDE.md` walkthrough covers publishing this service to a repository of your own and connecting it to Sentry. The service is `demo-app/`, part of the sentry-autofix quickstart in anthropics/claude-quickstarts.